# Troubleshooting: the `post-session` hook didn't finish after a repeated `SIGTERM`

**Applies to:** Claude Code self-hosted runners (public beta on Team and Enterprise plans).

**Symptom:** Someone signalled a runner more than once during shutdown. The runner vanished immediately, and the work of the `post-session` lifecycle hook is incomplete.

**Cause:** A `SIGTERM` that arrives while the runner is already draining force-exits it and skips the rest of the drain. Which signal that is depends on configuration:

* Without `--defer-shutdown-max-min`, the first `SIGTERM` starts the drain and the second forces the exit.
* With `--defer-shutdown-max-min <n>` (Claude Code v2.1.238 or later), a second signal during the `n` minutes or the post-release grace after them starts the drain at once. The signal after that force-exits the runner. A deferring runner also exits 0 at any stage as soon as it holds no sessions, so a clean early exit is not a fault.

**Confirm it:** Read the runner log. It records how many `post-session` hooks were still running when the drain started, and records the count again on a forced exit. A count above zero at the forced exit means a hook was mid-run.

**Fix, by host type:**

* *Bare host where an init process adopts orphans.* Nothing signals the hook, so it continues unsupervised and its timeout budget no longer applies. It can still die from `SIGPIPE` when it writes to the closed log pipe. Have the hook redirect its own output to a file if it must survive.
* *Kubernetes or Docker Compose recipes.* The runner is PID 1, so its exit ends the container and the hook with it.
* *systemd with the default `KillMode=control-group`.* The cgroup-wide kill reaches the hook.

In the last two setups, treat a forced exit as fatal to the hook and rely on the grace period instead.